The answer key of the support-desk example in anthropics/single-agent-loop-kit (`examples/support-desk/ANSWER-KEY.md`) offers what it calls "a reasonable worklist" for the six subagents of the made-up Tamberwick Home system. The list reads: merge `orders` and `shipping`, fold `returns`, fold `account`, call `diagnostics` as a tool, and leave `claims`. Each item corresponds to one of the four verdicts the key uses, which are `merge`, `fold`, `as-tool` and `keep`.